`k12-lesson-differentiation`, a skill in the GitHub repository anthropics/k12-teacher-skills, is licensed under Apache-2.0 and has two copyright holders, Anthropic, PBC and Learning Commons, both dated 2026. The `license` field in the skill's SKILL.md file records this and points to the LICENSE and NOTICE files for the full terms:

```yaml
license: "Copyright 2026 Anthropic, PBC · Copyright 2026 Learning Commons · SPDX-License-Identifier: Apache-2.0. Complete terms in LICENSE and NOTICE."
```